**Our proxy needs to load the org's Claude rate limits at boot. Do I have to write a page loop myself in Python?**

No. With the Anthropic Python SDK, a plain `for` loop over the result of `client.organization.rate_limits.list()` fetches additional pages as it goes. That call belongs to the Rate Limits API, which is part of the Admin API, so it needs Admin API credentials. The default client picks up an Admin API key from `ANTHROPIC_API_KEY`, and keys scoped to a single workspace don't work.

```python
import anthropic

client = anthropic.Anthropic()

for entry in client.organization.rate_limits.list():
    print(entry.group.type, entry.models)
    for limit in entry.limits:
        print(f"  {limit.type}: {limit.value}")
```

Every entry gives you `entry.group.type`, `entry.models` and `entry.limits`, and each item in `entry.limits` has a `type` and a `value`.